# One research agent, three screens: how `display` reshapes Claude's thinking blocks

Consider an agent on Claude Sonnet 5.6 that uses adaptive thinking in the Messages API, so Claude determines whether and how much to think. Its product has three screens, and each sets `thinking.display` differently. Switching is allowed from one request to the next. The field picks the text held in reasoning blocks and progress update blocks, while generation, billing, and the signature remain unchanged.

**Debug console: `"summarized"`.** Developers see summary text in both kinds of block without any beta header. The drawback is that progress updates and reasoning arrive with nothing to distinguish them.

**Activity feed: `"updates"`.** End users should read what the agent is doing but not its reasoning. With the beta header `thinking-display-updates-2026-08-18`, reasoning blocks come back empty and progress update blocks carry summary text.

```json
{"thinking": {"type": "adaptive", "display": "updates"}}
```

**Compact sidebar: `"titles"`.** This value needs the beta header `thinking-display-titles-2026-12-01`. A progress update block holds one title or none. A reasoning block holds zero or more thinking titles, provided the response is streamed.

The fourth value, `"omitted"`, empties both kinds of block.

All three screens share one edge case. On a request where Claude skips thinking, no thinking block is returned under any `display` value, so each screen needs a layout for a response that has none.